**Coinversa Pulse: Trader Positioning Data for Claude**

Coinversa Pulse is a plugin listed in the Claude marketplace. It supplies live trading data for crypto, stocks, gold and oil from Hyperliquid, so that a user can see what the best traders and whales (very large traders) are doing on markets such as Bitcoin, ETH and the S&P 500.

*Markets.* According to its marketplace listing, the plugin reaches Bitcoin, Ethereum, Solana and hundreds of crypto markets. It also covers stocks, with the S&P 500, Tesla, Nvidia and Apple named, along with gold and oil. All of these are markets as traded on Hyperliquid, so the activity that the plugin shows on Tesla or gold is Hyperliquid activity.

*Traders.* The listing says that Coinversa Pulse tracks every Hyperliquid wallet and groups traders by track record. The groups run from smart money and whales to what the listing calls "exit liquidity". The stated purpose of this grouping is to let a user "see who is positioned where, not just the price."

*Data types.* The plugin's coverage spans seven kinds of data:

1. live positions
2. liquidations
3. open interest
4. funding
5. order-book depth
6. full trading history with PnL (profit and loss)
7. HIP-4 prediction and outcome markets

The market list tells a user which assets can be examined, the track-record groups describe whose activity is in view, and the data types set out what can be learned about that activity.